**Q: What does the Claude Code Migration Kit do when porting reveals a bug in the original library? Fix it on the way through?**

A: It reproduces the bug first. In Run 1 (toml 0.10.2, Python to TypeScript, 2026-06-10), the quarantined native translator in the Step 2 bakeoff independently found 2 behaviors in the upstream Python library that were classified as defects for porting purposes. One was invalid TOML emitted near control characters, and the other was a crash on a leading control character. The run notes list both as upstream issue candidates. The ruling was to reproduce such behavior bug-for-bug, mark it BUG(port), and fix it only after parity with the original. That ruling is now rulebook amendment A2.1.